Before declaring a delegate class for the Zoom Video SDK on Linux, the Zoom plugin's "Session Join Pattern" example pulls in `zoom_video_sdk_api.h`, `zoom_video_sdk_interface.h` and `zoom_video_sdk_delegate_interface.h`, followed by `<stdio.h>` and `<atomic>`. The line `USING_ZOOM_VIDEO_SDK_NAMESPACE` comes next, and the class declaration follows it. This setup sits at the top of the header `BotDelegate.h`.

```cpp
#include "zoom_video_sdk_api.h"
#include "zoom_video_sdk_interface.h"
#include "zoom_video_sdk_delegate_interface.h"
#include <stdio.h>
#include <atomic>

USING_ZOOM_VIDEO_SDK_NAMESPACE

class BotDelegate : public IZoomVideoSDKDelegate {
```